Late at night a topology lecturer mistypes the name of the .tex file holding his question. He worries that Claude Code will spend hours trying to prove a filename.

The `/math-proof:siege` skill in the math-proof plugin guards against this. Some arguments can only be file paths: a single line ending in .md, .txt or .tex, or a single token with no spaces (once quotes are removed) that contains "/" or "\". When the argument is of that kind and no such file exists, the skill tells Claude to say in one sentence that no file exists at the absolute path it looked for, giving that path, and that the problem can instead be given in full as text after the command. Claude then stops. The absolute path lets the lecturer spot his typo or see that he started from the wrong directory.